**`BetaOrganizationUser` object**

`BetaOrganizationUser` is the object that represents one member in the `data` array returned by the Claude API's beta List Users endpoint, `GET /v1/organizations/users`. Its fields are `type` (always `"user"`), `id`, `added_at` (an RFC 3339 datetime string for when the user joined the organization), `email`, `name` and `role`.

```json
{
  "id": "user_01WxYzAbCdEfGhJkMnPqRsTu",
  "added_at": "2024-10-30T23:58:27.427722Z",
  "email": "user@example.com",
  "name": "Jane Doe",
  "role": "admin",
  "type": "user"
}
```